**Thinking blocks as sealed records in the Claude API**

When thinking is active, Claude reasons before it answers, and the Claude API returns that reasoning as `thinking` blocks in the assistant message's `content`. Each block carries a `signature`. A response can also hold `redacted_thinking` blocks. In a multi-turn conversation the application sends these blocks back, and the API accepts them only if three properties have survived the round trip.

The first is origin. A thinking block has to come from a real response, since there is no way to author one by hand. Reconstructing a block and leaving out the signature yields `messages.{i}.content.{j}.thinking.signature: Field required`. A signature that is present but truncated, altered or empty yields ``messages.{i}.content.{j}: Invalid `signature` in `thinking` block``. Store the signature whole.

The second is content and order. Rewording a block, moving it within the turn, or removing one from a run of blocks produces this message: "`thinking` or `redacted_thinking` blocks in the latest assistant message cannot be modified. These blocks must remain as they were in the original response." The word "latest" understates the scope, because the altered block may sit in any assistant turn, however early. Each turn goes back exactly as received, with its `redacted_thinking` blocks.

The third is location. Only `assistant` messages may contain thinking. An application that copies a block into a `user` message sees ``messages.{i}.content: thinking blocks may only be in `assistant` messages``, and it recovers by putting the block back in the assistant message that it came from.

All four messages arrive as 400 `invalid_request_error` responses.